**I've done ops for years. We have structured logs, central monitoring and distributed tracing. Isn't that enough to debug an AI agent?**

Not according to Anthropic's guide "Building effective AI agents." It calls those standard practices, then says AI applications introduce observability challenges that traditional application performance monitoring tools weren't designed to handle, because AI systems are non-deterministic with opaque reasoning processes. When an agent fails or behaves unexpectedly, you can't simply examine a stack trace. You need visibility into prompt chains, model decision paths, retrieval contexts, token consumption and the entire reasoning workflow. The guide says debugging requires understanding not just what happened, but why the model made specific decisions and how context flowed through multi-step reasoning chains.